**Q: I figure it's safer to grant every Claude surface up front in Claude Enterprise and just pull back whatever a group doesn't need. Reasonable?**

The costs run the opposite way. Adding a surface (a place members use Claude, such as Claude Cowork or Claude Code) later is cheap, because it is a role setting you can add whenever you like. Removal is the expensive direction. Once a group has built its workflows around a surface, revoking it takes away a tool people depend on in the middle of their work, and you will have to manage that change with the affected members. If you are unsure whether a group needs a surface, waiting costs you little.